**Q: How does the social studies differentiation plan end? Anything on what to do after the exit ticket?**

The teacher plan in Anthropic's `k12-lesson-differentiation` skill closes with three sections. "Why this works (1)" and "Why this works (2)" each give one specific tier design choice and the reasoning behind it. Both are required and cannot be dropped to meet the length budget.

Next Steps then routes students by exit ticket result:

- **Got it (exit ticket passes):** a connection to the forward standard or an upcoming lesson.
- **Almost there:** a targeted small-group or conferring move on a specific gap.
- **Needs re-teaching:** a specific reteach strategy, or a Tier 2/3 flag if the gap is persistent.